`known-systems.md`, the known-systems reference in the Claude for Manufacturing plugin, states that a large share of what runs in mid-market plants is on-prem, a decade old, and has a SQL database but no API at all. The file treats this as the normal case, not a failure case, and says the access ladder answers it at Tier 4 or Tier 7. Global Shop, JobBoss and E2 are rated 4 or 7 accordingly: they are typically on-prem SQL, and export is often the pragmatic answer.